Someone configuring a memory store (a named container for agent memories) in Terraform can choose to set four things beyond the required `name`: `description`, `metadata`, `deletion_protection` and `betas`. Four further values can be read but not set, namely `id`, `created_at`, `updated_at` and `archived_at`. This split between optional arguments and read-only attributes is the schema of the `anthropic_beta_memory_store` resource in the Anthropic Terraform provider.